Three machines are on offer to a chess-club app's developer for hosting an agent that keeps notes on opening lines: a Windows desktop, a MacBook, and a Linux box with a case-sensitive disk. The agent tends to name files like `Nf3.md` and `nf3.md`.

With memory stores in self-hosted Claude Managed Agents (beta on the Claude API), the worker process on the host writes the memories to disk, so the filesystem matters.

The Windows desktop is out. A POSIX filesystem is required, because the worker uses `O_NOFOLLOW` when it opens memory files, and Windows hosts are not supported.

The MacBook is usable but risky for these names. macOS volumes are case-insensitive by default, so two memory paths that differ only in case collide there.

The Linux box matches Anthropic's recommendation of a case-sensitive filesystem, on which `Nf3.md` and `nf3.md` remain two separate memories.